Commands and their results come first, interleaved, and the written answer follows. That is the layout of a Claude Messages API response after Claude has used the code execution tool. A developer building a log of what happened in the sandbox can walk the response content in order, reading what Claude ran together with the matching tool result blocks before reaching Claude's text. The blocks that hold the commands have the type `server_tool_use`.